**`javascript_exec` privileges and safeguards**

`javascript_exec`, an off-by-default member of the Claude API's browser use tool (`browser_toolset_20260801`), runs code with the page's full privileges. That includes the page's cookies, its storage and same-origin requests. Four safeguards go with enabling it. Use it only in sessions that hold no credentials. Keep your domain allowlist in force. Treat the value it returns as untrusted input. Log the code that Claude emits.